Oksana maintains one of the Model Context Protocol (MCP) SDKs and is tired of hand-building the plumbing for automated checks and package publishing. She would welcome common tooling, but she does not want to give up control over when her SDK ships.

The MCP Infrastructure Working Group offers that division of labor. It provides the SDK WG (the SDK Working Group) and SDK maintainers with shared tools for repository setup, access, CI and publishing. SDK maintainers keep responsibility for their SDKs and releases, so Oksana can use the shared tools while her SDK and its releases remain her responsibility. A similar arrangement applies to other Working Groups and Interest Groups: the Infrastructure Working Group provides tools for group setup, membership, communication and infrastructure, and each group keeps responsibility for its own work and services.